An accountant joined one Anthropic research study in October 2026 and a second one some months afterward. Her outlook had shifted between them, and she was curious whether each set of answers would be read in isolation.

Both studies used Anthropic Interviewer, the research survey tool that runs on consumer products such as Claude Free, Pro and Max. Under the terms for sessions completed on or after September 29, 2026, Anthropic may analyze the responses of a person who takes part in more than one study together. The reason is to understand how perspectives change over time. Her earlier and later answers may be examined side by side, and she should not assume that the two studies are kept apart. Sessions completed at other times are covered by a separate Anthropic Privacy Center article.